User profile fields on Claude Platform are all optional, which leaves the amount of disclosure to the platform. A user profile lets Anthropic tell one end customer's Claude API requests apart from others, and creating or using one requires no identifying information about that customer. You can add a name or metadata, or skip them. Anthropic doesn't verify the details that you do send.